No new field names have to be learned for an agent's instructions or its model choice when leaving a Messages API loop. A value like `model="claude-opus-5-6"`, formerly passed to `client.messages.create()` in Python, keeps its field, and so does the system prompt. What changes is where both are set. In Claude Managed Agents (beta), they belong on the agent definition.